Cache misses and invalid thinking blocks are the two problems that mid-conversation changes can cause for thinking in the Claude API. Changing the thinking type, the `type` value in the `thinking` object, between requests makes cached messages miss. Separately, changing the system prompt, the tools, or earlier messages can make later thinking blocks invalid. Thinking blocks are the response blocks that hold Claude's reasoning. The preserved thinking rules say which edits to history are safe.